**`traces.endpoint_url` is null on one of my Anthropic telemetry destinations. Where do the traces go?**

They go to the destination's top-level `endpoint_url` with `/v1/traces` appended. In the Anthropic Terraform provider's `anthropic_telemetry_destinations` data source, each item has two attributes with this name. The top-level `items.endpoint_url` is the base URL of the destination's OTLP/HTTP endpoint. The nested `items.traces.endpoint_url` is the full URL that the API posts traces to, exactly as registered, or `null` if the destination doesn't have one. When the nested value is set, the API posts traces to that URL. When it is `null`, as in your case, the API builds the address from the base URL plus `/v1/traces`.